**Where to record why your server refused Claude's grant**

Explanations placed in a token response's `error_description` field go unread by Claude in Claude Tag's federated agent access, so an authorization server should keep them in its own log. That log is where troubleshooting starts when the thread shows HTTP 502 with `injection failed`. Look for a 4xx reply to a `POST` on the token endpoint, which signals that Claude's identity token was turned down as a JWT bearer assertion. The reply body is usually `{"error":"invalid_grant"}`.